**Data dictionary: warehouse columns for Claude Enterprise cost data**

These entries describe a table loaded from the cost and usage reports of the Claude Enterprise Analytics API.

**Amount (exact decimal, dollars).** The API returns currency as a decimal string whose unit is the cent. The string `"41280.000000"` means $412.80 USD. The loader parses a decimal and divides by 100. Binary floating-point parsing is avoided for values that might exceed several million dollars.

**Model (nullable).** In a report grouped by `model`, usage or cost that isn't attributed to a model arrives as `model: null`. Code execution and some flat fees are examples. Some such rows from before November 1, 2026 (UTC) say `model: "no-model"`, which carries the same meaning, so the loader stores both as null.

**Context window (nullable).** Rows without a model can also have `context_window: null`.

**Product (nullable).** In a report grouped by `product`, anything not attributed to a known product has `product: null`. Part of the latest hours' usage and cost can sit here temporarily. That recent portion has no user either, so `user_usage_report` and `user_cost_report` omit it. A later refresh fills in the product, plus the user if one exists.

**Write mode: replace by day.** A cost stored under a null product can return later under a named product. Merging would keep both copies, so re-fetched days overwrite what was stored.

The conversions in Python:

```python
from decimal import Decimal

def cents_to_dollars(value: str) -> Decimal:
    return Decimal(value) / 100

def stored_model(value):
    return None if value == "no-model" else value

cents_to_dollars("41280.000000")  # 412.80 dollars
```